A computer science student, Amara, wants to try a tiny edit on her course project before trusting an AI tool with anything larger. She is unsure whether she has to name the file, and she wants to see what gets changed. In a Claude Code terminal session she can type a small request such as:

```text
add a hello world function to the main file
```

Claude Code locates the appropriate file and displays the change. If it asks for approval before making the edit, Amara selects **Yes** to let it go ahead. An approval prompt does not appear in every case. The session's permission mode is the setting that determines which actions Claude can take without checking with her first.